**Q: My screenshot handler returns just the image and the tab inventory. A page title changed during one of those calls and Claude wasn't told until later. How do I get it there immediately?**

Add a brief text block next to the image. In the browser use tool (`browser_toolset_20260801`), the API appends the `Tab Context` footer, its rendering of your `browser_state` tab inventory, to a result's text. When a result has no `text` block and reports no download event, nothing gets rendered or remembered for it. The tab context waits for the next result that includes both text and a `browser_state` block.

A block as small as this is enough to deliver the change on the screenshot result itself:

```json
{ "type": "text", "text": "Screenshot captured." }
```